A harvest-planning assistant for a vineyard sets an environment variable pointing at this season's yield data, then runs an analysis that acts as though the variable never existed. The developer has given Claude two ways to run things: the bash tool (`bash_20250124`) and the code execution tool.

Those tools are two separate execution environments on Claude Platform. Commands requested through the bash tool run in a local shell session that the developer's application owns. The code execution tool runs in Anthropic's sandboxed container. No state passes between them, so a variable exported in the local shell is absent from the container, and the reverse also holds.

The remedy is to prompt Claude to tell the environments apart. Here the prompt would say that the yield data and its variable live in the local bash session, so steps that depend on them belong there.